To reach the artifacts of the current session in Claude Code 2.1.281, a user opens one footer pill, shown as `⧉ name` or `⧉ N`, which replaced the separate links under the prompt. It leads to `/artifacts`, where this session's items appear at the top. Scripts hosted on unpkg.com also became loadable in artifact pages with this release, through a change to the Artifact tool.